If a team wants the 1M-token context window and 128K max output (the synchronous Messages API limit) of the legacy Claude Opus 5 but not its $5 input / $25 output base price per million tokens, three current models keep those limits at a lower base price. They are Claude Opus 5.6 at $4 / $20, Claude Sonnet 5.6 at $2 / $10, and Claude Haiku 5.5, whose pricing starts from $0.10 / $0.50. The one current model priced above Claude Opus 5, at $8 / $40 with the same limits, is Claude Fable 5.2.